**Workload authorization grant checks run on each request**

Workload authorization grants, the JWTs that a self-hosted Claude Managed Agents deployment trades for access tokens, need full validation on each request. The authorization server checks the signature, `typ`, `aud`, `exp`, `jti`, the agent's identity, `resource` and `scope` every time. The reason is that the deployment's users create the agents and choose the MCP server, the scope and the tenant (`aud_tenant`).